**Trading Comps in S&P Global's Investment Banking / M&A tear sheet**

S&P Global's partner-built plugin, published in the GitHub repository anthropics/financial-services, contains a tear-sheet skill that produces short company profiles as Word documents. Its Investment Banking / M&A reference (`references/ib-ma.md`) covers profiles of potential targets, acquirers and pitchbook companies. One part of such a profile is Trading Comps, a table that sets the company beside comparable firms, called comps or peers.

The table pairs valuation multiples with operating metrics, because bankers read the two together and not multiples in isolation. EV stands for enterprise value, and NTM (next twelve months) marks a forward multiple.

| Metric | [Company] | [Comp 1] | [Comp 2] | [Comp 3] | Peer Median |
|---|---|---|---|---|---|
| EV/Revenue (NTM) | | | | | |
| EV/EBITDA (NTM) | | | | | |
| Revenue Growth % | | | | | |
| EBITDA Margin % | | | | | |

Forward multiples are mandatory whenever the data tools return them. The reference treats a table with only trailing multiples, when forward data exists, as a significant gap, on the grounds that bankers price deals on forward earnings.

Peer columns come from one of two places. Comps named by the user each receive a column of their own. When the user names none, Claude is told to identify 3-5 public peers with the competitors tool and pull their multiples and operating metrics. A table showing the company alone is considered incomplete for any banking use case.

Two exceptions apply. If peer queries have been attempted and only the company's own multiples are available, the sheet shows those and lists selected peer names beneath the table. For a private company, Trading Comps is skipped.